**I ran the reminder demo from the Claude with Amazon Bedrock course and Claude confirmed my reminder. Will I actually get a notification on that day?**

No. The `set_reminder` function provided in Claude Academy's "Claude with Amazon Bedrock" course only prints output. In the course's sample run, the notebook printed the reminder "Go to the doctor appointment" for 2025-07-12T00:00:00, and that printed text is what the tool produces.

A tool here is a Python function that your code runs when Claude asks for it, so the effect depends on what the function does. The provided `set_reminder` isn't connected to any reminder service. It could be extended to integrate with an actual reminder system, which is work you would add yourself.